**Under 300 lines, meant to be translated**

Fewer than 300 lines of code hold the core logic of one Claude API agent implementation, and production features were deliberately left out of it. It prescribes nothing; a developer working in another language or with a particular production stack is free to carry the patterns over, with Claude Code suggested in the README as help for doing so. The implementation in question is the `agents` project of the GitHub repository anthropics/claude-quickstarts.